Say you committed a plugin at `plugins/deploy-tools` inside the repository that your organization syncs to claude.ai, and you want organization sync to distribute it to members. On a Team or Enterprise plan, a relative path must begin with `./`, so the location is written as `./plugins/deploy-tools`. That path becomes the `source` value of the plugin's entry in `.claude-plugin/marketplace.json`:

```json
{ "name": "deploy-tools", "source": "./plugins/deploy-tools" }
```